Predictive churn scoring, personalized sales outreach and routine IT requests were three kinds of internal work that one work management company moved to Claude. The churn pipeline, built by a technical account manager, drew on Snowflake health data and connected it to the company's own platform. On the IT side, agents powered by Claude automatically dealt with 30% of helpdesk tickets. The company reporting these uses was Smartsheet.